**Self-hosted runners behind a TLS-inspecting proxy**

Relying on `GIT_SSL_NO_VERIFY` may no longer get Anthropic-managed git through a proxy that inspects TLS on a Claude Code self-hosted runner. The breaking change dated from 2.1.283 and was reported with version 2.1.345 on December 10, 2026. The instruction was to point git at the proxy's certificate authority (CA) file, and the variable that holds it is `GIT_SSL_CAINFO`.